To work with a Denodo Virtual DataPort database from Claude Desktop, a set of MCP tools covers schemas, views and VQL queries. Schema and view tools are `get_database_schema`, `get_view_names` and `get_view_schema`, while `run_vql_query` and `validate_vql_query` deal with queries. Further tools take names on the pattern `<database_name>_query_<tagged_view_name>`. The extension that supplies them all is the Denodo MCP Connector.